**Briefing: How the `/research` Command Sets Its Bar for Evidence**

*Subject.* The `/research` slash command belongs to the research-agent demo in Anthropic's claude-agent-sdk-demos GitHub repository. Its prompt gives Claude a strategy in five steps, named Break Down the Topic, Parallel Research, Source Quality, Output Requirements and Synthesis, and then adds a list of Quality Standards. Three of these parts govern how much evidence is gathered and how it is judged.

*Volume and recency.* The Parallel Research step calls for researcher subagents, the helper agents that search the web, to be spawned for each subtopic. Each one should carry out 3-7 web searches. The stated focus is "authoritative, recent sources (2024-2025)".

*Preferred material.* Under Source Quality, three kinds of material get priority: academic papers, official docs and reputable news. Claims are to be cross-referenced from multiple sources, and any conflicting information is to be noted.

*Closing standards.* The Quality Standards list has four items. Every subtopic needs a minimum of 3 sources. Diverse perspectives should be included. Areas where information is uncertain or conflicting should be flagged, and knowledge gaps should be noted for potential follow-up.

*Points to keep apart.* The command's two numeric rules about evidence measure different things. The 3-7 range counts searches per researcher, while the minimum of 3 counts sources per subtopic. Conflicting information is addressed twice, once in the Source Quality step and again in the Quality Standards, where uncertain information is named alongside it.